A consultant maintaining Terraform for several clients needs one environment lookup to send an extra beta value with its request. She worries that adding it will replace the values already being sent.

It will not. In the Anthropic Terraform provider (public beta), the `anthropic_beta_environment` data source takes an optional `betas` argument, a List of String. Its entries are values to send in the `anthropic-beta` header, and they are added to two others: `managed-agents-2026-04-01`, which is always sent, and the `betas` set on the provider itself. She therefore lists only the extra values and has no need to repeat `managed-agents-2026-04-01`.

```hcl
variable "environment_id" {
  type = string
}

variable "extra_betas" {
  type = list(string)
}

data "anthropic_beta_environment" "client" {
  environment_id = var.environment_id
  betas          = var.extra_betas
}
```